**Q: Do I still have to paste my API key into the chat when Claude needs it during a browser task?**

No. Anthropic's Claude changelog announced on Dec 18, 2026 that, during a browser task, you can enter PINs and API keys in a secure form instead of pasting them into the chat. The form covers both kinds of value. You type the PIN or key into it, and the browser fills it in on the page. The option applies to the built-in browser in Claude Cowork, Claude in Chrome, and the cloud browser. At the time of that announcement it was rolling out on Pro, Max, and Ultra plans, and on eligible Team and Enterprise plans.